A language-practice app for travelers runs on Claude Platform on AWS. Its developer is preparing to offer Anthropic's safeguards and would like a single identity record to cover the entire app. He has drafted a script to create that record tonight and intends to mention it to Anthropic next week.

The record is a user profile, created by one of the calls that onboard a customer to Enterprise Frontier Safeguards (EFS). Using one user profile for a whole application works differently on Claude Platform on AWS and on Claude Models on Google Cloud (Anthropic managed): the company has to ask its Anthropic account team first.

The timing rule is broad. The question goes to the account team before any user profiles are created, so the script stays unrun, and no trial profile gets made either, until he has asked.